`type` and `thinking.display` are the two names to know when parsing thinking in Claude Haiku 5.5 responses. The `type` field identifies each content block, and code should select blocks by it, because one or more `thinking` blocks can come first even if the request never mentions thinking. The `thinking.display` setting governs thinking text, which is omitted by default. Setting it to `"summarized"` returns summarized thinking.